# Debit and Credit Reference for Standard Month-End Entries

This table collects the typical entries given by the journal-entry-prep skill in the Finance & Accounting plugin of Anthropic's GitHub repository anthropics/knowledge-work-plugins. Each row names the account debited and the account credited.

| Entry | Debit | Credit |
|---|---|---|
| Accounts payable accrual | Expense account (or capitalize if asset-qualifying) | Accrued liabilities |
| Depreciation | Depreciation/amortization expense (by department or cost center) | Accumulated depreciation/amortization |
| Prepaid amortization | Expense account (insurance, software, rent, etc.) | Prepaid expense |
| Salary accrual | Salary expense (by department) | Accrued payroll |
| Bonus accrual | Bonus expense (by department) | Accrued bonus |
| Benefits accrual | Benefits expense | Accrued benefits |
| Payroll tax accrual | Payroll tax expense | Accrued payroll taxes |
| Recognize previously deferred revenue | Deferred revenue | Revenue |
| Recognize revenue with new receivable | Accounts receivable | Revenue |
| Defer revenue received in advance | Cash / Accounts receivable | Deferred revenue |

Several rows carry conditions in the skill. The accounts payable accrual applies to goods or services received but still uninvoiced at period end. Depreciation is booked periodically and covers both tangible and intangible assets. The salary accrual is for pay periods that do not line up with month-end.

Prepaid amortization runs over the benefit period of the item. Items commonly treated this way, according to the skill, include insurance premiums, which are typically 12-month policies, along with software licenses and subscriptions, maintenance contracts, deposits for conferences and events, and rent paid ahead where the lease terms make that applicable.

Deferred revenue appears on both sides of the table: it is credited when revenue is received in advance and debited when that revenue is later recognized.